Every outside service that Ingrid's brewery-inventory assistant touches has needed hand-written glue code, and she wonders whether some vendors already host something that Claude can call. Her assistant runs on the Claude API.

Some do. Several companies have deployed remote MCP servers of their own, each opening remote access to various services and tools over the MCP protocol. Developers on Claude Platform reach these servers with the Anthropic MCP connector API. Ingrid can check whether a vendor she relies on is among those companies, starting with the examples in Anthropic's documentation. If she finds one, she reviews that server's documentation, gets the required authentication credentials, and follows the company's connection instructions. The example servers are third-party services that Anthropic does not own, operate or endorse, and she should connect only to those she trusts.